The MGT Quoting plugin, which licensed insurance agents use to quote MGT small-business commercial insurance from Claude, has Claude follow MGT's own quoting steps for whichever product the agent requests. Claude classifies the business, asks only for the details that product needs, creates a draft quote, and validates the draft before rating, the step in which the quote is priced.